**SSH remote sessions with a Bedrock named profile**

SSH remote sessions in Claude Desktop on 3P change where authentication happens when the app uses a named AWS profile (`inferenceBedrockProfile`) for Amazon Bedrock. Claude Code signs in on the remote host rather than on the user's device. Each host therefore needs a profile with the same name. If that profile needs a sign-in, the user signs in to it on the host.